An application that wants to show a new workflow run's name, description and declared phases can read all three from one event in the Claude Managed Agents beta. For sessions whose agent uses dynamic workflows, the stream delivers `name`, `description`, `phases` and `workflow_run_id` together in `workflow_run.created`, which marks the creation of the run. Ordinarily the run then receives a status event. Code should not depend on that in every case, because after an interrupt the follow-up status event might be missing.